**Q: Got the `code` from Zoom's redirect. Now what?**

Exchange it for tokens by posting to Zoom's token endpoint. For the Zoom MCP server, the OAuth setup guide of the partner-built Zoom plugin (in Anthropic's knowledge-work-plugins repository) shows this command:

```bash
curl -X POST https://zoom.us/oauth/token \
  -u "CLIENT_ID:CLIENT_SECRET" \
  -d "grant_type=authorization_code&code=CODE&redirect_uri=REDIRECT_URI"
```

Fill in the placeholders with your own values. `CLIENT_ID` and `CLIENT_SECRET` are the client ID and client secret you noted when creating the General app, `CODE` is the authorization code copied from the redirect URL, and `REDIRECT_URI` is the app's redirect URL. The exchange returns an `access_token` and a `refresh_token`, and you should store both of them.